**I keep hearing that group sharing arrived in Claude Enterprise in August 2026. Was that the first time we could share anything at all with a group?**

No. Projects came first. Claude Enterprise users were already able to share projects with groups before August 13, 2026. What Anthropic added on that date, in beta, was the ability to share skills with a whole group as well. So the August update extended an existing kind of sharing to skills and did not introduce group sharing from nothing. Skill sharing does carry its own admin requirement: an admin has to turn on group sharing for skills and allow sharing with the group in question before it works.